`enablePurgeProtection` is the Azure Key Vault property that shows whether purge protection is on, and Claude's customer-managed encryption keys (CMEK) require it to be `true`. You can read it with `az keyvault show`, where it appears as `properties.enablePurgeProtection`. A value of `false` or `null` means you have to turn purge protection on first. The change is permanent for that vault: once on, purge protection can't be turned off.